**Stuck on "Admin access needed", and I AM an admin**

*A vendor sent me an enrollment link for Anthropic's Verification Portal. I administer our company's Anthropic organization, yet I'm blocked. I'm also a member of a second organization.*

Check which organization is selected. **Admin access needed** appears when you aren't an admin or owner of the organization currently chosen, and only those two roles can link a user profile, the vendor's Claude Platform record for your traffic. If the portal is pointed at the second organization, where you may lack that role, switch to the one where you are an admin or owner.

Someone who holds neither role in a suitable organization can't complete the link. In that case an admin or owner of their Anthropic organization has to open it.